**Request paths for Claude Code behind a proxy or custom certificates**

Some model requests from Claude Code moved to deeper URL paths on December 17, 2026, for Pro, Max and Ultra sessions that use custom certificate or TLS settings. Release 2.1.352 made that change and gave notice that every paid subscription behind a proxy or custom certificate authority would follow from January 5, 2027 or later. These requests go under `/v1/messages/`, so write proxy rules as a prefix match on `/v1/messages`.

```
/v1/messages
```